**Limiting which organizations Claude Code users can reach**

A user who authenticates Claude Code with a different organization doesn't get your server-managed settings, the policy a Team or Enterprise Owner sets in the claude.ai console. To narrow the set of organizations reachable with client-supplied credentials, apply a control in the network instead of in the client. That network-level access control is called Tenant Restrictions, and it is described in the Claude Help Center.